The address mcp.buildonce.ai is where the connector called Buildonce connects. That connector is one of two components packaged in a Claude marketplace plugin for putting web pages online from an AI, and the other is the publish-and-host skill. Together, the Buildonce connector and the publish-and-host skill are what the listing shows as included in Build Once AI Pages.